A colleague hands the developer of an auto-parts lookup bot some notes with two Claude Console labels and asks for the same setup in Python, with one Google Cloud Storage bucket.

Under Enterprise Frontier Safeguards (EFS, in beta), each label has an Admin API field. **Sealed Safety Data storage** is `inference_data_privacy.safeguards_storage`. **Safety Case and Transcript storage** is `inference_data_privacy.transcripts_storage`. Transcripts and Safety Cases aren't sealed, so the developer's team can read them. One bucket can serve both: set `transcripts_storage` to type `external` with the same `id`, in the same request.

```python
client = anthropic.Anthropic()

bucket = {
    "type": "external",
    "external_storage_id": "estrg_01SDCCSbTxrXDpWc1phhtcfK",
}
workspace = client.beta.organization.workspaces.update(
    "wrkspc_01AbCdEfGhJkLmNpQrStUvWx",
    inference_data_privacy={
        "safeguards_storage": bucket,
        "transcripts_storage": bucket,
        "human_review": {"type": "disabled"},
    },
    betas=["efs-2026-10-01"],
)
```

The `human_review` line is needed because an attach alone doesn't turn Anthropic Human Review off.